SEP-986 is the Model Context Protocol (MCP) proposal, created on 2025-07-16, that set out to give tool names a standard format. When it was written, MCP prescribed no such format, and implementations had adopted a variety of conventions that differed in separators, casing and character sets. The proposal named the possible consequences of this inconsistency: confusion, errors in tool invocation, and difficulties in documentation and automation. SEP-986 is now a Final historical record, and the current MCP specification holds the authoritative rules.